A systems architect is planning an agent whose jobs will run far longer than the model can hold in view at once. His draft budget includes a separate search and storage layer to feed old information back in, and he wants to know whether that is the only route.

Anthropic's April 2026 agent harness article acknowledged that long-running agents can exceed the limit of a single context window. It questioned the common assumption that memory systems should rely on retrieval infrastructure around the model. Much of Anthropic's work, it said, had focused on giving Claude simple ways to choose for itself what content to persist.

Two examples followed. Compaction lets Claude summarize its past context to maintain continuity on long-horizon tasks. A memory folder lets Claude write context to files and later read them as needed. In both, Claude selects what to keep.